**`deploymentRuns` in TypeScript**

`deploymentRuns` is the TypeScript spelling of the deployment runs resource in Claude Managed Agents (beta); Python writes `deployment_runs`. It has two methods, `list` and `retrieve`. The deployments themselves are managed through `client.beta.deployments`, whose six methods are named alike in both languages.

```
client.beta.deployments.create / update / pause / unpause / archive / run

Python:     client.beta.deployment_runs.list / retrieve
TypeScript: client.beta.deploymentRuns.list / retrieve
```